Point-in-time queries against historical releases are possible with a timeseries library that AI agents can reach through a plugin in the Claude marketplace. The quantitative series in it deal with energy market prices, flows, inventories, demand, and supply. This library is one of the three content types used by the Energy Aspects connector for Claude.